**Q: I already get a `join_url` back from Zoom's REST API. I can just hand that to the Meeting SDK to join, right?**

No. The `build-zoom-meeting-sdk-app` skill in the Zoom plugin for Claude (repository anthropics/knowledge-work-plugins) states that the REST `join_url` is not a Meeting SDK join payload. The Zoom Meeting SDK join path needs two things: an SDK signature and an SDK join call.

The signature is a JWT signed with your SDK Secret. In the skill's web Client View example, the join call is `ZoomMtg.join()`, which receives the `signature` together with `sdkKey`, `meetingNumber`, `userName` and `passWord`. No `join_url` appears among those fields; the skill treats `join_url` as a browser link belonging to the REST meeting link flow.